**Minimal Google Vertex AI setup for Claude in PHP?**

*I've got a Google Cloud project ID. Which package, which class, which arguments? Short version please.*

On top of the Anthropic PHP SDK (`anthropic-ai/sdk`), install Google's auth package, which the Vertex AI client needs:

```bash
composer require google/auth
```

Then create the client with the static method `fromEnvironment()`, passing the named arguments `region` and `projectId`:

```php
use Anthropic\Vertex;

$client = Vertex\Client::fromEnvironment(
    region: 'global',
    projectId: 'my-project-id',
);
```

Replace `my-project-id` with your own project's ID. The constructor of `Vertex\Client` is private, so `new` can't be used on it from your code. That differs from the standard `Anthropic\Client`, which is built with `new Client()`.